`df -h` on Linux is a quick way to test the first suspect when write requests to self-hosted Claude Managed Agents on Docker Compose return a `529` error: a full Docker disk. Run the check immediately. Session volumes live on the same disk as the database, and once it fills, PostgreSQL can stop within minutes, after which reads fail as well. When the disk turns out to have free space, the server might just be under load, so retry the request.